Chaining, piping and command substitution let one shell string run more than the program it starts with, so the operators `&&`, `|`, `;`, `` ` `` and `$()` are refused outright when the string comes from Claude. The same code accepts only executables named on an allowlist, because a blocklist does not suffice. It also runs inside a container, VM or restricted user account, applies timeouts and resource limits, and records each command in a log. Together these measures secure the untrusted `command` input of the Claude API's bash tool.